At month end, Tomasz, an accounts receivable analyst, copies invoice details out of the billing system by hand and pastes them into chat so that Claude can help. He does it this way because the controller does not want sales or engineering reaching billing through Claude.

A members-only tool in Claude Tag removes the copying. The billing system may be connected to the private finance channel alone. Once it is, only the finance channel's members can have Claude use it, and from any other channel or DM Claude behaves as if that tool does not exist. Claude's reach inside billing is set by the account created for it, which is kept to the least access the work needs. The controller should keep the member list tight, since every member can get, through Claude, whatever that account can read.